Engineers at a video-streaming service ask their assistant things like "should we split this service in two?" It answers alone, since nothing is edited and no review step fires. The developer wants these judgment calls to get a second opinion.

The beta advisor tool lets the executor model consult a stronger advisor model. Anthropic's alternative prompt for Claude Haiku 4.5 coding workloads and its checkpoint for under-calling Opus executors both contain this instruction:

```text
Call advisor for design, architecture, and risk questions where you won't touch a file.
```

Both prompts then tell the executor to call the advisor first whenever its response would be analysis or a recommendation with no other tool calls, because a second opinion is most valuable there. The Opus version adds an explicit exemption: simple factual lookups and arithmetic are answered directly. It should be added only after missed consults are observed.